**I assumed having Claude make Word and PowerPoint files was a paid, desktop-only perk. Am I out of luck on the Free plan with just my phone?**

You're not. Code execution and file creation, the feature that lets Claude run code to generate Excel, PowerPoint, Word and PDF files, is open to all Claude users. That covers the Free, Pro, Max, Ultra, Team and Enterprise plans. It also isn't tied to the desktop app: the feature works on the web, in Claude Desktop and in Claude Mobile. A Free account on a phone therefore qualifies on both counts, plan and platform.